A coding assistant lets its agent ask a second model for guidance on hard refactors. A user types a follow-up during one of these consultations, and it seems to sit unanswered while the status still reads busy. The developer wonders whether async tools should have prevented the wait.

In Claude Managed Agents (beta, header `managed-agents-2026-04-01`), the second model is an advisor model. A thread stays `running` while it consults the advisor, and a message can wait for the advice. The delay is expected in a session with async tools, so the interface can show the follow-up as pending.

Async tools also have a boundary here. They work in sessions that use advisors and defined outcomes, but they don't apply to an advisor's thread or to the thread of an outcome evaluation.